Justin Spratt, an executive at the Australian AI and data analytics company Quantium, said in a Claude Enterprise customer Q&A with Anthropic that most enterprises don't yet realize "the agent layer doesn't technically have to be tethered to the infrastructure layer." The agent layer is where a company builds its AI agents, and the infrastructure layer is the cloud it runs on. According to Spratt, enterprises treat the two as a single decision, and he considers that a mistake.